**Example on-call handoff prompt for Claude Cowork**

This prompt asks Claude Cowork to write an on-call handoff brief, where CS means customer support:

```
Write the on-call handoff for my shift. Cover pages and incident channels from the last 7 days, CS escalations from #support-escalations, and production deploys. For each, note status (resolved, monitoring, still open), the one-line cause if known, and what the next on-call should watch. Write it to the on-call folder and post it to #oncall.
```

It works with or without the Engineering plugin.